Dmitri's report generator grabs the first item in Claude's reply and treats it as the answer. Since he moved to Claude Sonnet 5.5 (`claude-sonnet-5-5`), that first item is sometimes the model's reasoning instead.

Extended thinking responses can contain several kinds of content block, so code in the Anthropic Python SDK should loop over `response.content` and branch on `block.type`. A `"thinking"` block has its text in `block.thinking` and a signature in `block.signature`. A `"redacted_thinking"` block has `block.data`. A `"text"` block holds the final answer in `block.text`.

```python
for block in response.content:
    if block.type == "thinking":
        print(block.thinking)
        print(block.signature)
    elif block.type == "redacted_thinking":
        print(len(block.data))
    elif block.type == "text":
        print(block.text)
```

On Claude Sonnet 5.5, `block.thinking` is empty unless the request sets `"display": "summarized"` inside the `thinking` parameter, and a response may have no thinking block at all.